A team that still depends on an older Claude model may find it on a cloud platform after retirement. Claude Models on Google Cloud (Google managed) continues to carry Claude Opus 4.1, Claude Opus 4 and Claude Sonnet 4. Bedrock also carries Claude Opus 4.1, and Amazon Bedrock (bedrock-runtime) is where Claude Sonnet 4.5 remains. Outside those platforms, Anthropic lists all four of these models as retired.